A $10,000 implementation grant is one part of the support that goes to nonprofits hosting an AI-trained fellow through Anthropic. Hosts also receive Claude licenses and API credits, dedicated office hours with Anthropic, and two in-person convenings, and the fellows themselves are fully funded. This package is what host organizations get from Claude Corps.